**Hitting the limit in the middle of an afternoon**

Jonas is an indie game developer on a Max plan who uses Claude Code in a JetBrains panel. Halfway through fixing a physics bug, a banner tells him he has reached his usage limit. In the past he would leave the editor and hunt around in a browser for his options.

Claude Code 2.1.301, released October 15, 2026, added a "Get more usage" link to the usage-limit banner. It appears for Pro and Max plans, in both the VS Code and JetBrains panels. When the banner shows up, Jonas can click the link right there.

His collaborator, who has a Pro plan and works in VS Code, gets the same link. The addition named only those two plans and those two editor panels.